**If I switch on usage credits in Claude to get through one busy week, am I stuck with them afterward?**

You aren't. Usage credits, which let Pro, Max, and Ultra subscribers keep working at pay-as-you-go pricing after reaching their plan's limits, can be disabled at any time. Go to Settings > Usage in your Claude account, the same place where you enabled them, and turn them off. From then on you have access only to your plan's included usage, so reaching a limit no longer switches your requests over to credits.